`bedrock-runtime` on Amazon Bedrock supports Claude's mid-conversation system messages, which are `role: "system"` entries appended to `messages` after a conversation has begun. Availability there is stable with one restriction: requests must use InvokeModel, because Converse is not supported. The feature is also stable on the Claude API, Amazon Bedrock, Claude Platform on AWS, Microsoft Foundry, and Claude Models on Google Cloud in both variants, Anthropic managed and Google managed.